`Version` and `System` are the fields set on `anthropic.BetaAgentUpdateParams` when the Anthropic Go SDK replaces the system prompt of a Claude Managed Agents agent. `Version` identifies the version being updated and is written as `anthropic.Int(agent.Version)`. `System` holds the new prompt, wrapped in `anthropic.String`. The filled struct is the final argument of `client.Beta.Agents.Update`, a method in the beta namespace, and an update that changes the agent creates a new version.

```go
updatedAgent, err := client.Beta.Agents.Update(ctx, agent.ID, anthropic.BetaAgentUpdateParams{
    Version: anthropic.Int(agent.Version),
    System:  anthropic.String("You are a helpful coding agent. Always write tests."),
})
```